**Why a forced call turned out to be `wait`**

You required Claude to call some tool, expecting one of your own, and the response contained a call to `wait`. In a Claude Messages API request with async tools, that is valid: the wait tool, used for pausing until a slow result arrives, counts among the request's tools. A `tool_choice` of `any` is what permits the pick. To demand one particular tool, the wait tool included, name it with a `tool_choice` of `tool`. Either form depends on the model and its thinking setting permitting forced tool use.